A historical society wants a cross-referenced index of sixty years of meeting minutes. The full archive is far more text than one Claude request can hold, and the volunteer developer has been pasting in decades one at a time and merging the results by hand.

Claude Platform's orchestrator strategy is the multimodel option for work that exceeds one context window. The approach is to split the work and hand the parts to lower-cost models. Here, that means dividing the minutes into portions that each fit and letting a lower-cost model such as Claude Haiku 5.5 index each portion.

Anthropic measured a second model in two shapes. The other, the advisor, suits a lower-cost model that stalls only on hard decisions. Both are tradeoff levers that exchange cost for intelligence, so the developer should measure results on the actual archive.